In headless runs, `/claude-api build-eval` falls back to a simpler way of asking. This `claude-api` skill command, which builds an eval for a Claude app, normally gathers decisions with `AskUserQuestion`, a tool that batches several multiple-choice questions into one call. When that tool isn't available, Claude asks one short question at a time to get the same decisions.